**Four mistaken beliefs about Idira SWA federation with the Claude API**

With Workload Identity Federation, a workload trades a JWT-SVID (a short-lived JWT from Idira Secure Workload Access, or SWA, carrying its SPIFFE ID) for an Anthropic access token. A federation rule matches the JWT-SVID and targets an Anthropic service account.

**"A rule with no `audience` accepts any audience."** It does not. When `audience` is left out, the rule goes on checking for `https://api.anthropic.com`.

**"Since Anthropic checks the audience, one JWT-SVID can safely serve several services."** A JWT-SVID that lists both Anthropic and another service could be presented to Anthropic by that other service. Request the Anthropic audience alone. With the Python `spiffe` library, `fetch_svid` takes the audience as a set of strings:

```python
from spiffe import JwtSource

jwt_source = JwtSource()
svid = jwt_source.fetch_svid(audience={"https://api.anthropic.com"})
```

**"A new workload with different access can join an existing rule."** Keep one rule for each Anthropic service account. A workload that needs different access gets a new rule and a new service account.

**"The token-file and token-provider setups need unrelated environment variables."** SWA workloads hand the JWT-SVID to the Anthropic SDK either through a file maintained by spiffe-helper or through a token provider function that fetches it from the SWA Agent. Four variables are common to both:

- `ANTHROPIC_FEDERATION_RULE_ID`
- `ANTHROPIC_ORGANIZATION_ID`
- `ANTHROPIC_SERVICE_ACCOUNT_ID`
- `ANTHROPIC_WORKSPACE_ID`

The fifth, `ANTHROPIC_IDENTITY_TOKEN_FILE`, belongs only to the spiffe-helper setup, where its value is `/run/swa-agent/anthropic/token`.